Vertex AI gained the 1M token context window on August 26, 2025, according to Anthropic's announcement of that date. The window was not new by then. Beta support for it in Claude Sonnet 4 had launched on August 12, 2025 on the Claude API and Amazon Bedrock, which put the Vertex AI availability two weeks after the first launch.